Default effort is the value that the effort parameter takes on the Claude API when a request does not set it. For Claude Fable 5 and Claude Fable 5.2 the default is `high`. For Claude Opus 5.6, Claude Sonnet 5.6 and Claude Haiku 5.5 it is `medium`. Effort is what steers adaptive thinking, in which the model decides how much to think. A model that has no default effort value does not support the parameter.